**Q: I was browsing Anthropic's financial-services repo on GitHub and found something called skill-creator among the finance tools. What is it doing there?**

A: The skill-creator skill sits in the financial-analysis vertical plugin of the anthropics/financial-services repository, at `plugins/vertical-plugins/financial-analysis/skills/skill-creator/SKILL.md`. Its subject is skills themselves: its description calls it a "Guide for creating effective skills." It is meant for users who want to create a new skill, or update an existing one, that extends Claude's capabilities with specialized knowledge, workflows, or tool integrations. A team that wants to package its own procedure for Claude, or revise a skill it already has, is the intended user.